**I assumed that sending null resets any field on a Claude Managed Agents deployment. Is that right?**

Only for some fields. On the beta Update Deployment endpoint (`POST /v1/deployments/{deployment_id}`), four fields cannot be cleared at all: `agent`, `environment_id`, `initial_events` and `name`. You can change them or omit them, but not remove them. The `async_tools` field likewise cannot be null.

Five fields can be cleared. Null clears `budget` and `schedule`. An empty string or null clears `description`. An empty array or null clears `resources` and `vault_ids`. To leave any field unchanged, omit it from the request body instead of sending null.